Two organizations calling the Claude API can have different limits, and one organization's limits can grow as it continues to use the API. Usage history and account standing explain this, because they are what the platform uses to place each organization automatically. The level an organization is placed on is its usage tier, and limits are defined tier by tier.